# Code review: a cross-platform `sessionStatusLine` for Claude Desktop on 3P

A colleague proposed this value for `sessionStatusLine`, the key that makes Claude Desktop on 3P (third-party mode) run a program and show its first line above the message box.

```json
{
  "sessionStatusLine": {
    "platformOverrides": {
      "windows": {"command": "C:\\Users\\Public\\status.cmd"},
      "linux": {"command": "/home/shared/status.py"}
    }
  }
}
```

**The top-level `command` is missing.** It is required. Devices on a system left out of `platformOverrides`, macOS here, run it, and it must be set even when all three systems have an override.

**`windows` is not a valid name.** The names are `win32`, `darwin` and `linux`. An unknown name, or a path in the wrong form, turns the status line off on every operating system. A `win32` path starts with a drive letter, and a `darwin` or `linux` path has no drive letter and no backslash.

**Neither location is allowed.** Users must not be able to change the file. Windows needs an `.exe`, `.ps1`, `.cmd` or `.bat` file under a Program Files folder on the Windows drive. On macOS and Linux, the program or executable `#!` script and every parent folder must be owned by root and not writable by group or others, and the file cannot be under `/home`, `/net` or `/Volumes`. Otherwise it does not run, and the log says why.

**The script's interpreter needs review too.** Claude does not check the `#!` line, so users must not be able to reach the interpreter. Interpreters can also load code from the user's folders, so start `status.py` with `#!/usr/bin/python3 -I` or ship a compiled program.

```json
{
  "sessionStatusLine": {
    "command": "/opt/example/status.py",
    "platformOverrides": {
      "win32": {"command": "C:\\Program Files\\Example\\status.cmd"}
    }
  }
}
```

Hold the merge until all devices are updated. An older version rejects the whole setting when `platformOverrides` is present and shows no status line.